**Sizing a ticket: "Bump dependencies for Claude Opus 5.6"**

A ticket with this title looks like a version bump. Before estimating it, split it into the layers that sit between your Messages API code and Claude Opus 5.6.

**Layer one: the SDK.** If the code refers to models by SDK constant, it needs the latest SDK version, which is where the Claude Opus 5.6 constant is found. Compare major version numbers. When the update stays within your major version, this layer is only the update. When it lands on a new major version, add a subtask for migrating to API version `2026-10-21`.

**Layer two: frameworks and gateways.** Some of these tools rewrite requests according to the model ID. Confirm that the release you run recognizes `claude-opus-5-6`. One that doesn't might turn the ID away, or pass along settings that Claude Opus 5.6 refuses.

**Layer three: your own requests.** Current dependencies don't make old requests valid. With only the ID replaced, a call that works on today's model can come back from Claude Opus 5.6 as a 400 error. To size this layer, have Claude report the problems while making no changes:

```text
/claude-api list what breaks moving to claude-opus-5-6. Don't edit code.
```

Attach the report to the ticket and estimate from it. When the work is scheduled, Claude can do the migration itself:

```text
/claude-api migrate this project to claude-opus-5-6
```

An estimate is ready when it answers three questions: whether a major SDK version is crossed, whether the gateway release knows the ID, and how many request settings must change.